**Do beta requests need extra IAM permissions on Claude Platform on AWS?**

Calling the beta variant of a route on Claude Platform on AWS takes no additional IAM action beyond the one already mapped to that route. A principal allowed `CreateBatchInference` for `POST /v1/messages/batches`, for instance, is covered for the beta form of that call as well. The rule holds for every action, since each one extends to requests sent with the `anthropic-beta` header.